**Q: Which credential do I paste in to connect GitHub to Claude Tag? I figured it works the same way as GitLab.**

It doesn't work the same way, and there's no credential to paste. In Claude Tag, GitHub is managed through the Claude GitHub App. The steps are on the Configure GitHub access page, which is separate from the per-service connection guides. GitLab does have one of those guides, Connect GitLab, which covers creating a credential as a dedicated identity, filling in the connect form and setting the **Allowed websites** value. Use the app for GitHub and the credential-based guide for GitLab.